The `ant__` prefix is not allowed on custom tool names in Claude Managed Agents, and this also affects agents that already store such a tool. An agent in that state accepts only one kind of update: a request that sends `tools` with the `ant__` tool left out. Sessions are restricted too, since creating a new session that would run with such a tool is refused with a 400 error.